A tunnel client log line with `exceeds limit 100` says that your Claude Enterprise MCP tunnel has more routes than its route limit allows. Three options are available. You can remove routes, you can move some of them to another tunnel, or you can ask your Anthropic account team about the route limit.